`temperature`, `top_p` and `top_k` are sampling parameters that the Claude API has removed for Claude Opus 5.6, Claude Sonnet 5.6, Claude Opus 5.5, Claude Opus 5, Fable 5/5.1/5.2, Opus 4.8 and Opus 4.7. A request to one of these models that includes any of the three returns HTTP 400. The fix is to delete the parameter from the request body. One exception exists: Claude Sonnet 5.6 can accept a default value before API version `2026-10-21`.

A body with no sampling parameters:

```json
{
  "model": "claude-opus-5-6",
  "max_tokens": 1024,
  "messages": [{"role": "user", "content": "Summarize this changelog."}]
}
```